Claude Fable 5 gave more trustworthy answers in JetBrains's evaluations, CTO Vladislav Tankov told Anthropic in August 2026. When its code ran, he said, it passed JetBrains's tests far more often than either Opus model it was compared with. Tankov considered this important because code that runs but produces wrong answers is the most expensive kind of failure to catch.